An executive assistant at an engineering consultancy is asked by her CFO whether the email inviting him to be the responsible person for the company's verification was really sent from their Anthropic organization. She passes the question to IT.

IT looks in the Compliance API activity feed, `GET /v1/compliance/activities`, for the type `verification_program_role_invite_sent`. This activity is logged when a person is invited by email to hold a role in the organization's verification program. Two of its fields describe the invitation: `program_slug` names the verification program that the role belongs to, and `role` gives the role offered, either `"accountable_officer"` or `"unspecified"`. An entry with `role` set to `"accountable_officer"` shows that an invitation for that role went out. If IT scripts this lookup, the script should tolerate unfamiliar `role` values, because new ones may be added over time.